`MERCHANT_ANALYSIS_CODE_EXECUTION` and `MERCHANT_ANALYSIS_MODEL` are two environment variables for the retail example (ACME) in Anthropic's anthropics/commerce-agents repository, and both are read in `retail/api/agent_config.py`. The first defaults to `0`, and a value of `1` mounts the hosted code execution tool in the retail analysis delegate. The second chooses that delegate's model, and leaving it unset means the main model is used.

```bash
MERCHANT_ANALYSIS_CODE_EXECUTION=1
```